**Self-check: four questions on Claude API inputs and context edits in Go**

Each answer applies to the Anthropic Go SDK. Try the question before reading on.

**1. A program holds a PDF as `pdfBytes`. How does it reach Claude?**
It is encoded to base64 first, then placed in a user message as a document block beside the prompt:

```go
b64 := base64.StdEncoding.EncodeToString(pdfBytes)

msg := anthropic.NewUserMessage(
    anthropic.NewDocumentBlock(anthropic.Base64PDFSourceParam{Data: b64}),
    anthropic.NewTextBlock("Summarize this document"),
)
```

**2. Which structs cover a PDF hosted online and a document that is only text?**
`URLPDFSourceParam{URL: "https://..."}` points at the hosted PDF, and `PlainTextSourceParam{Data: "..."}` carries the text. Either one is passed to `anthropic.NewDocumentBlock` where the base64 struct stood.

**3. Compaction, a beta feature, can return a block containing a summary. How is that block recognized, and may it be printed?**
Iterate over the response content and use a type assertion on `AsAny()`:

```go
for _, block := range resp.Content {
    if _, ok := block.AsAny().(anthropic.BetaCompactionBlock); ok {
        fmt.Println("compaction block")
    }
}
```

Reporting that a block arrived is fine. The summary itself can hold secrets, so it belongs neither on screen nor in logs.

**4. Is `compact-2026-01-12` the right beta for every context edit?**
No. That identifier is for compaction. The other two edit types, `BetaClearToolUses20250919EditParam` and `BetaClearThinking20251015EditParam`, require `Betas: []anthropic.AnthropicBeta{"context-management-2025-06-27"}` on the request.